**How the configurable-command template reads settings**

The configurable-command template in the marketplace guide of plugin-dev's command-development skill parses user settings with plain shell tools. An `if [ -f ... ]` test confirms that `.claude/plugin-name.local.md` exists, and each setting is then pulled out of that file's YAML frontmatter by a `grep`, `cut` and `tr` pipeline.

```bash
if [ -f ".claude/plugin-name.local.md" ]; then
  # Parse YAML frontmatter for settings
  VERBOSE=$(grep "^verbose:" .claude/plugin-name.local.md | cut -d: -f2 | tr -d ' ')
  COLOR=$(grep "^color:" .claude/plugin-name.local.md | cut -d: -f2 | tr -d ' ')
  MAX_RESULTS=$(grep "^max_results:" .claude/plugin-name.local.md | cut -d: -f2 | tr -d ' ')

  echo "✓ Using user configuration"
else
  echo "Using default configuration"
  echo "Create .claude/plugin-name.local.md to customize"
fi
```